# Test plan for a Python helper that creates Managed Agents sessions

The helper under test wraps `client.beta.sessions.create` in the Python SDK for Claude Managed Agents. It accepts an optional list for `initial_events`, the field that sends events together with the create request. Five checks cover its contract with the platform.

**1. Seeded start.** Pass one `user.message`. Assert that `status` on the create response is `running`. The test must not wait for the session to move from `idle` to `running`: a non-empty list starts the agent loop within the create call, the session never visits `idle` first, and a wait on that transition never returns.

**2. Empty list.** Run the helper once with `initial_events=[]` and once without the field. Both sessions should report `idle` with no work started, since the two calls are equivalent. Make no assertion that a sandbox exists yet, because it is provisioned when the session first needs one.

**3. One bad event among good ones.** Send three valid messages plus one invalid event. Expect a rejected request and no session, as validation is all-or-nothing.

**4. Error codes.** Parametrize over these inputs:

| Input | Expected status |
|---|---|
| Two `user.define_outcome` events | 400 |
| A `user.define_outcome` lacking `rubric` | 400 |
| 101 file-sourced `document` blocks spread over several events | 400 |
| A body above 32 MB | 413 |

The third row matters because the ceiling of 100 is counted over the entire list, not per event.

**5. Reading events back.** Assert that the helper does not look for the seeded events in the create response, which omits them. It should call `sessions.events.list(session.id)` and find them there, each with an ID assigned by the server.